"Always start with the default model and effort level," a Claude Enterprise setting, leaves users free to change model and effort within a conversation, but their next conversation returns to the default. If the default changes, for example to a newer version of the chosen model, new conversations follow it. The setting covers chat, Cowork, Claude Code, Claude for Office, Claude Design, and Claude Science. One exception: members who have Auto through the model router (beta) start new web and desktop chats in the unified Claude experience on Auto.